**Sorting K-12 rubric criteria into four buckets**

Anyone scoring an AI-generated lesson plan with the rubrics from Anthropic's k12-teacher-skills repository will find each criterion filed under exactly one of four categories. A criterion concerns pedagogy, rigor, output and formatting, or model scaffolding. These categories carry the letters P, R, O and M, which also appear in criterion identifiers such as `P1` and `R3`. The repository's evals README calls this four-bucket scheme the P/R/O/M framework.